**Q: `ant auth login --profile admin --admin` dies with `This organization doesn't allow signing in without an API key`. Any workaround?**

Yes. Request the scope explicitly: run the `ant` CLI sign-in commands again with `--scope "org:admin"` where `--admin` was.

```bash
unset ANTHROPIC_API_KEY

ant auth login --profile admin --scope "org:admin"
export ANTHROPIC_AUTH_TOKEN=$(ant auth print-credentials \
  --profile admin --access-token)
```

The `--admin` flag adds `org:admin` to the scopes that a sign-in normally requests, whereas this variant gives you a token with only `org:admin`. Expect one limit as a result. The token can manage your Claude Console organization, but it can't call Claude, so sending a message with it won't work.